`client.Beta.Sessions.Delete` deletes a Claude Managed Agents session in the Anthropic Go SDK. The session ID is the positional argument after the context, followed by an `anthropic.BetaSessionDeleteParams` value that can be left empty. The method returns two values; the example discards the first and checks the error. Like session creation, it lives under `client.Beta`.

```go
_, err = client.Beta.Sessions.Delete(ctx, session.ID, anthropic.BetaSessionDeleteParams{})
if err != nil {
    panic(err)
}
```